**I usually just grab whatever the newest Zoom Meeting SDK build is for my Mac app and assume my callback code keeps working. That's fine, right?**

The partner-built Zoom plugin for Claude, in Anthropic's knowledge-work-plugins repository, recommends a stricter habit. Its versioning reference for the macOS Meeting SDK lists this compatibility practice: "Pin exact SDK package and re-test controller/delegate contracts on upgrade." Pinning means fixing your project to one exact SDK package instead of taking whichever build happens to be newest. When you do decide to move to another version, test again how your app works with the SDK's controllers and delegates, and do not assume that those contracts carried over unchanged. The recommendation applies whenever the SDK is upgraded.